**How to run the "translate everything" step of a Claude Code migration**

Step 3 of the six-step process in Anthropic's July 16, 2026 code migration article translates the whole codebase. It introduces the multi-agent loop used for all remaining steps: implement, review and fix. A rulebook of translation instructions already exists at this point.

1. **Assign models by role.** Implementer work can be offloaded to smaller models, with reviewers kept on larger ones. Mike Krieger used Claude Sonnet, with no version stated in the article, for the 12 subagents he fanned out in the main part of his Python-to-TypeScript migration.

2. **Make the queue mechanical.** Have a batch script treat a file as done when its translated version exists on disk, and have it slice the pending files into batches for implementer agents. Rebuilding the queue from disk on every run makes the migration resumable by construction.

3. **Counter excess caution.** The article, without naming a particular model, observes that agents at this stage can be overly cautious about how much work they do. A blunt, emphatic prompt instruction can fix this, along with the context that the compiler will catch mistakes in the next step.

4. **Flag uncertain code.** Whatever a translator can't execute confidently gets a marker for step 4 to deal with:

```
// TODO(port): <reason>
```

5. **Review adversarially.** Two reviewers, each working in a separate context, evaluate what the implementers produce. A third agent receives any disagreement between them.

6. **Fix repeated mistakes in the rulebook.** If a reviewer keeps finding one error across files, add a sentence to the rulebook and regenerate the affected batch. The rulebook grows throughout the step, and the code is never hand-patched against it.